Restaurant menus arrive as PDFs, and a Claude app rewrites each one as a web page. The developer building its eval has two files per case, the menu that went in and the page that came out, and has been dumping both into the same list.

The claude-api skill's eval format gives them separate homes. An input artifact belongs on the case's row in `results.jsonl`, inside an `attachments` array:

```json
"attachments": [{"kind":"pdf","ref":"baseline/inputs/case_3.pdf","alt":"source doc"}]
```

The full viewer (`build-report.mjs`) shows it above the first user turn, so a reviewer sees the menu before the conversation starts. An output artifact, such as the generated page, goes on the trace turn that produced it. The `ref` path is relative to the flow root. The lite report renders neither kind of artifact and links the trace file instead.